**Briefing: Versions, Cleanup and Updates in the Zoom Plugin's Video SDK React Native Runbook**

**What the document is.** `RUNBOOK.md`, the Video SDK React Native 5-Minute Preflight Runbook, belongs to the partner-built Zoom plugin in the anthropics/knowledge-work-plugins repository. Its instruction is "Use this before deep debugging." The skill does not require the file, which is described as an operational convention that is recommended. `SKILL.md` is the skill's entrypoint.

**Before a release.** Names in the SDK and API can drift from one version to another, the runbook warns. Teams are told to validate the current names against the docs or the repository's raw-docs before they release.

**Before a deployment update.** The cleanup and upgrade check asks that SDK version compatibility be re-checked ahead of deployment updates. The runbook's fast decision tree, a short list that pairs symptoms with likely causes, returns to versions: inconsistent behavior after an update points to a mismatch between the wrapper version and the native SDK version.

**At the end of each session.** The same check covers teardown. The app should leave or end the session and release helper and client resources. Listeners should be removed so that a rejoin does not produce duplicate callbacks.

**When media state is stuck.** Listeners appear in the decision tree as well. Stuck media state points either to an issue with listener binding or order, or to a permission or device problem.